**My `system` prompt for a Claude Managed Agents agent lists the built-in tools I'd like it to use. Is that how tool access gets decided?**

Tool access is a separate field from `system`. Both are top-level fields of the request that creates the agent, `POST https://api.anthropic.com/v1/agents`, and the one that governs tools is the `tools` array. The built-in tools come as a group called the agent toolset, which you add as an array entry whose `type` is `agent_toolset_20260401`. Settings inside that entry switch individual tools on or off:

```json
"tools": [
  {
    "type": "agent_toolset_20260401",
    "default_config": { "permission_policy": { "type": "auto" } },
    "configs": [
      { "name": "web_fetch", "enabled": false },
      { "name": "web_search", "enabled": false }
    ]
  }
]
```

Managed Agents is in beta, so the request carries the header `anthropic-beta: managed-agents-2026-04-01`.